# Worked example: reading SessionStart input after a 90-minute break

A developer resumes a long Claude Code conversation an hour and a half after Claude last replied. A `SessionStart` hook, which runs when a session starts or resumes, receives this JSON (on stdin, for a command hook):

```json
{
  "session_id": "abc123",
  "transcript_path": "/Users/.../.claude/projects/.../00893aaf-19fa-41d2-8238-13269b9b3ca0.jsonl",
  "cwd": "/Users/...",
  "hook_event_name": "SessionStart",
  "source": "resume",
  "model": "claude-opus-5",
  "seconds_since_last_response": 5400,
  "context_tokens": 182340,
  "prompt_cache_likely_expired": true,
  "estimated_cache_write_usd": 1.1396
}
```

**How the session began.** On top of the common input fields, `SessionStart` hooks get `source` and may get `model`, `agent_type`, and `session_title`. The value of `source` is one of `"startup"`, `"resume"`, `"clear"`, `"compact"`, or `"fork"`, the same values the matcher uses. Here it is `"resume"`.

**Why four extra fields appear.** The last four fields need Claude Code v2.1.251 or later, a `source` of `"resume"` or `"fork"`, and a transcript with at least one response from Claude.

**What the values say.**

1. `seconds_since_last_response` is 5400. It counts wall-clock seconds since the resumed transcript's last response, which works out to 90 minutes.
2. `context_tokens` is 182340. The resumed session's first request re-sends that many tokens as its prompt.
3. `prompt_cache_likely_expired` is `true`. That value appears when the last response is older than the session's prompt cache lifetime, or when a later compaction replaced the cached conversation.
4. `estimated_cache_write_usd` is 1.1396. This estimates, in US dollars, the cost of writing those 182,340 tokens to the prompt cache on the session's model. The response is not included.

The hook sees these numbers before the first request goes out, so it can report what resuming costs, for example in a `systemMessage`.